**Explaining the purpose of an MCP client or server in words**

A Model Context Protocol (MCP) server may want to say which kinds of tools or resources it offers, and a client may want to state the use case it is intended for. Schema version 2026-07-28 gives either side an optional, human-readable string for such context on purpose and capabilities. It is the `description` field of the `Implementation` interface:

```ts
description?: string;
```